**The role of `zoom-general` in the Zoom plugin**

The Zoom plugin is a partner-built Claude plugin in Anthropic's knowledge-work-plugins GitHub repository, made for planning, building and debugging Zoom integrations. Its work is divided among skills. One of them, `zoom-general`, has a reference file called the Query Routing Playbook, which tells Claude how to direct a developer's question to the right skills.

The playbook gives `zoom-general` a coordinating job: it is the routing and orchestration layer. The limit on that job is stated directly: "Do not implement product-specific logic in `zoom-general` if a specialized skill exists." When a skill such as `zoom-oauth` or `zoom-webhooks` covers a topic, the product-specific work belongs in that skill.

Routing has a defined result. The playbook's goal is to turn a complex developer query into four outputs, which are also the fields of its JSON handoff contract:

- `selected_skills`
- `execution_order`
- `assumptions`
- `next_actions`

Two rules restrain how Claude arrives at that result. The first concerns size: the chain of skills is to stay minimal, and extra skills are not added without explicit need. The second concerns uncertainty. If confidence in the route is low, Claude asks one focused question before it settles the final routing. The playbook supplies two such questions: "Do you need embedded Zoom meetings, or a fully custom video session UI?" and "Is webhook latency acceptable, or do you require persistent low-latency events?"